**Q: We haven't signed in to the Gmail connector yet. I'm guessing the outside counsel status skill still works and simply sticks to markdown files. Right?**

That's right. The oc-status skill in Anthropic's litigation-legal plugin, from the anthropics/claude-for-legal repository, tells Claude to create Gmail drafts only if the Gmail MCP is authenticated. The Gmail MCP is an MCP server you configure in your own environment, as the plugin does not bundle it. When it is not authenticated, the skill produces the markdown drafts alone and notes this in the run summary, the `_summary.md` file in the dated output folder. The status-request emails to outside counsel are still written, but as files for you to send manually.